**I have my `BetaRunnableTool` objects in Java. How do I start the loop with Claude and see each reply?**

Build a request, hand it to `client.beta().messages().toolRunner(...)`, and loop over the result. The tool runner is the Anthropic Java SDK's beta helper that runs requested tools and returns their results to Claude. Check your import: this call uses the beta class `com.anthropic.models.beta.messages.MessageCreateParams`.

```java
import com.anthropic.models.beta.messages.MessageCreateParams;

BetaToolRunner runner = client.beta()
    .messages()
    .toolRunner(MessageCreateParams.builder()
        .model(Model.CLAUDE_OPUS_5_6)
        .maxTokens(1024)
        .addUserMessage("What's the weather like in Paris? Also, what's 15 + 27?")
        .addTool(getWeather)
        .addTool(calculateSum)
        .build());

for (BetaMessage message : runner) {
    IO.println(message);
}
```

This example targets Claude Opus 5.6 and registers each tool with its own `.addTool` call. `BetaToolRunner` is iterable, so a for-each loop gives you one `BetaMessage` from Claude per iteration.